A developer designing an agent asks where the procedure for handling a task should live. He is tempted to let the agent jot down whatever it learns during each run and treat those notes as its instructions.

The Warp team, which builds self-improving agents on the Claude Platform, warns against conflating skills with memory. In their account, skills are procedural and stable. They capture "how to do X," they are run-agnostic, and they are changed deliberately. Memory is different: the agent writes it automatically at inference time, and it never stops changing. In Warp's own loop, the deliberate change to a skill happens through a pull request that an improver agent opens and a human reviews and merges. The developer's task procedure fits Warp's description of a skill.